"Write every instruction yourself" is an instruction-limiting guardrail for non-promptable Claude offerings, the kind whose limits the product enforces. It rules out three things for end customers: changing the system prompt, choosing Claude's tools, and adding "custom instructions." The rule holds even when those controls would be only an option, so an optional custom instructions setting is excluded as well.